**Trying to pick between Claude Opus 5.6 and Claude Sonnet 5.6. Do I lose context or freshness by going with Sonnet?**

You lose neither. Both models offer a 1M-token context window, a max output of 128K tokens on the synchronous Messages API, and a reliable knowledge cutoff of October 2026. They also share always-on adaptive thinking, in which the model chooses how much to think, and the `effort` parameter that steers it defaults to `medium` on the Claude API for both. Among these specifications, price is what separates them. Claude Opus 5.6 costs $4 per million input tokens and $20 per million output tokens, while Claude Sonnet 5.6 costs half that, at $2 and $10.